**Which cost number do I compare Claude models on after an eval?**

Compare them on cost per completed task. An eval is a set of cases that you run every model on, and each case is one task with an expected answer. Getting the figure takes two steps. First add up what every call in one model's run costs, which gives the run cost. Then divide the run cost by the number of tasks that the model completed, meaning the ones it got right.

In Claude Academy's August 2026 demo, Claude Sonnet 5 had a run cost of $0.0984 and completed 50 of 50 tasks, which came to $0.0020 per completed task at the rates listed then. Work out the same figure for each model that meets your accuracy requirement.